**Do admin console settings apply in local Cowork sessions?**

*We configured Claude Code policy in the claude.ai admin console. Will it also govern Cowork sessions that staff run on their own machines in the Claude Desktop app?*

No. Settings delivered from the claude.ai admin console are called server-managed settings, and in a Cowork session running on the user's machine in the Claude Desktop app, Claude Code does not fetch them from that console.

Such a session does read policy that has been deployed to the device, with one exception. If your organization's Claude Desktop configuration sets `requireCoworkFullVmSandbox`, the session doesn't read device policy either. Before relying on device-deployed policy for local Cowork sessions, check whether that key is set.